A travel-research agent looks up flights and hotels on the web from a self-hosted Claude Managed Agents server. The developer finds that the model in use rejects any request that compels it to use one specific tool.

The server can be told about this through the model's entry in `models.settings`, the settings-file map, keyed by model ID, that changes the built-in model catalog. The field `forced_tool_choice_supported` records whether the model accepts a request that forces it to call one tool.

Such requests have a narrow purpose: the server sends them only in order to run a `web_search` or `web_fetch` call. Once the developer sets the field to `false`, the server never forces a tool on that model.